**Pointing a request at an existing container**

Isabel is a data analyst automating monthly reports with Claude. An earlier step of her pipeline worked in a container, and she has its identifier saved. She wants the follow-up request in her bulk job to use that same container, but she can't tell where the identifier goes.

In the Message Batches API (beta endpoint `POST /v1/messages/batches`), each request's `params` object accepts an optional `container` parameter, a container identifier for reuse across requests. It can be given as a string, as a `BetaContainerParams` object, or as null. The string form is enough for Isabel, who puts her saved identifier in place of the placeholder:

```json
{"container": "YOUR_CONTAINER_ID"}
```

The field sits in the `params` of the individual request, next to `model`, `max_tokens` and `messages`.